**External Researcher Access Program**

The External Researcher Access Program is an Anthropic program that gives free API credits to researchers who work on AI safety and alignment topics that Anthropic considers high priority. The credits cover Anthropic's standard model suite, and non-standard or nonpublic models are outside the program. Its stated aim is to support this research and lower the barrier to entry for it. Researchers have to apply, and Anthropic reserves the right to reject a submission for any reason.